**The Restricted security profile**

Restricted is one of three example security profiles for Claude Desktop on third-party (3P), each a set of configuration keys that an administrator starts from and adjusts. It is meant for regulated environments. Its purpose has two parts: the organization controls what users can connect Claude Desktop to, and the deployment keeps Anthropic supportability. The other two profiles are Standard and Locked down.